`owner/repo@branch` is a format that the **Repository** field accepts in a plugin submission to Anthropic's directory. It is one of two ways to specify a tracked branch, the branch the directory follows for new versions, whose name contains a slash. The other is typing the name in **Branch or tag (optional)**. Either one replaces pasting a folder link, which the developer should avoid for such a branch.